**Should I keep my dedupe logic and manual header after switching to `betaAutoResumeMiddleware()`?**

*Our TypeScript code sets `resumption-2026-10-08` itself and strips repeated text from resumed streams. We're moving to the SDK helper for Resumable Messages.*

The helper takes over both jobs for requests made through `client.beta.messages`. Once you pass `betaAutoResumeMiddleware()` when creating the client, with a limit on resuming requests per turn, the Anthropic TypeScript SDK enables the Resumable Messages beta and sends the beta header for you. Its stream doesn't repeat output produced before a pause, so there is nothing to strip. You still need a check on the final response, which can be unfinished if the turn reaches your limit or gets no token.